**Fixing which model ID a Claude Code alias points to**

To make the `sonnet` alias in Claude Code resolve to one specific model ID, put that ID in `ANTHROPIC_DEFAULT_SONNET_MODEL`. The `opus` and `haiku` aliases each have a variable of their own: `ANTHROPIC_DEFAULT_OPUS_MODEL` for the first and `ANTHROPIC_DEFAULT_HAIKU_MODEL` for the second. Placing them under the `env` key of `~/.claude/settings.json` applies the pins every time `claude` runs. Replace each placeholder with the ID you want.

```json
{
  "env": {
    "ANTHROPIC_DEFAULT_SONNET_MODEL": "your-sonnet-model-id",
    "ANTHROPIC_DEFAULT_OPUS_MODEL": "your-opus-model-id",
    "ANTHROPIC_DEFAULT_HAIKU_MODEL": "your-haiku-model-id"
  }
}
```